# Device `parentSettingsBehavior` alongside a Claude apps gateway

`parentSettingsBehavior` in each device's Claude Code managed settings still matters when Claude Desktop on third-party (3P) uses a Claude apps gateway's `code` settings. A Code session that starts without the gateway's `code` settings follows the device's settings instead. To keep Claude Desktop's policy values, administrators should set `"merge"` on each device as well as in the gateway's `code` settings, for example in `managed-settings.json`:

```json
{
  "parentSettingsBehavior": "merge"
}
```